**Mapping Security posture results to SQL columns**

A data engineer loading Compliance API Security posture responses into a SQL database can take column types and nullability from the response rules.

```sql
CREATE TABLE posture_run (
  organization_id TEXT,
  evaluated_at    TIMESTAMP WITH TIME ZONE,
  comments_status TEXT
);

CREATE TABLE posture_control (
  id TEXT, setting_name TEXT, status TEXT, rating TEXT,
  current_value TEXT, desired_state TEXT,
  attestation_state TEXT,
  attested_at TIMESTAMP WITH TIME ZONE,
  comment TEXT, attested_by_user_id TEXT
);
```

`posture_run` stores three of the five top-level fields. The fourth, `type`, is always `security_posture`, and the fifth, `controls`, feeds the second table. `evaluated_at` records when every control was evaluated, and `comments_status` records whether attestation comments were read. The API sends every field every time and uses `null` for a missing value, which maps directly to SQL `NULL`.

Both time columns use a timestamp type deliberately. A value has six fractional digits, as in `2027-02-09T09:00:02.417305Z`, or none, so text ordering is unreliable.

The last four columns flatten the `attestation` object: `state`, `attested_at`, `comment`, and the `user_id` inside `attested_by`. In Anthropic's example, returned to a key with `read:compliance_org_data` and `read:compliance_user_data`, each non-null attestation includes an object like `{"type": "user_actor", "user_id": "user_01WxYzAbCdEfGhJkMnPqRsTu"}`.

`setting_name` gets neither `NOT NULL` nor `UNIQUE`, because it can be `null` and two controls can share it. To compare values, join it to the `name` of an entry in the same organization's effective settings, using a left join because a match may not exist. `current_value` and `desired_state` are English display text with changeable wording, and queries should not parse them.